Leila, a graduate student, bought Claude Max on her iPhone a month ago. She wants to call Claude from a script that sorts survey answers. She worries that subscribing on her phone disqualifies her from the plan's developer benefit, and she'd rather not enter a card anywhere else.

Neither worry blocks her from the monthly API credits for the Claude Platform. Max, Ultra, and Team subscriptions are eligible whether the person subscribed on the web, iOS, or Android. The claim itself happens on claude.ai in a web browser, so Leila opens claude.ai on her laptop and goes to Settings > Billing.

She also needs no payment method on Claude Platform: a card isn't required to claim the credit or to use it. If the credits run out and her organization has no other credits, her API requests stop until the next monthly credits arrive.